Only the words matter to a Ruby kiosk program at an aquarium, which displays Claude's answers to visitors' questions as they are written. Its developer has been looping over every streamed event and filtering by hand to pull out the text.

The Anthropic Ruby SDK has streaming helpers that remove this filtering. A stream returned by `anthropic.messages.stream(...)` has a `text` method, and iterating over it yields just the text as it arrives.

```ruby
anthropic = Anthropic::Client.new
stream = anthropic.messages.stream(
  max_tokens: 1024,
  messages: [{role: :user, content: "Why do octopuses change color?"}],
  model: Anthropic::Model::CLAUDE_OPUS_5_6
)

stream.text.each do |text|
  print(text)
end
```

Using `print` keeps the fragments running together on screen. `stream.text` is one of several conveniences: `messages.stream` also exposes helpers for accumulation, along with SDK-specific events.